The `fto-triage` skill, part of the ip-legal plugin in Anthropic's claude-for-legal GitHub repository, gives a structured first look at patents that might block a product. It is not a freedom-to-operate (FTO) opinion. For every patent the triage surfaces, the skill instructs Claude to write out the open questions that a real FTO study would answer. The instruction about format is short: "List them plainly." The triage raises these questions and leaves their resolution to the full study.